**Q: Our team has set ways of doing things, and I'd want Claude to follow them. My understanding is that Cowork can be taught our processes. Is that right?**

Yes. Cowork, which Anthropic describes as the mode of Claude for delegating real, multi-step work beyond chat, can be taught how a team works. Anthropic names four means of doing it: global instructions, projects, skills, and plugins. These encode your processes so that Claude runs them the way you would. Teaching Cowork a team's way of working is one of the three learning topics of Anthropic's one-hour, on-demand webinar "Cowork Workshop: Foundations," alongside handing Cowork a first task and using Cowork wherever your work lives.